**Q: Rough math please: 10 million input tokens and 2 million output tokens a month. What do I pay on Claude Fable 5.2, and is Claude Mythos 5.2 priced differently?**

Both models have the same rates: $8 USD per million input tokens and $40 USD per million output tokens. For your volume, with no prompt caching, that is $80 for input plus $80 for output, or $160 USD on either one.

The previous models, Claude Fable 5 and Claude Mythos 5, cost $10 USD per million input tokens and $50 USD per million output tokens. Identical token counts there come to $100 plus $100, or $200 USD. Your actual counts may shift after a migration, so re-baseline cost on your own workload instead of relying on this estimate alone.